**Two experiments: finding history edits in live traffic, and pricing enforcement of Claude's thinking prefix check. Same request config for both?**

Use two configs. The prefix check verifies that the conversation before a replayed `thinking` block is unchanged. For live traffic, send only the `thinking-binding-controls-2026-08-01` beta header. On a request that gets no error, the Claude API then labels failures `thinking_mismatch_allowed` and drops nothing, which suits edit hunting in production.

That run can't show what enforcement costs, because no reasoning was lost. For the cost experiment, also set the behavior inside the `thinking` object:

```json
"block_binding": {"prefix_mismatch_behavior": "drop_block"}
```

The other mode is `"error"`. Write the name exactly as shown: `block_binding.prefix_mismatch_behavior` is the only documented spelling.